To tell which of several MCP App widget copies in a Claude conversation is newest, each copy needs an ordering value from the server. The server supplies two with every tool result: its wall-clock time as `createdAt`, and a monotonic counter as `seq`. Both travel in the typed JSON payload slot that MCP tool results offer, `structuredContent`. In TypeScript, a cart tool's handler includes them like this:

```ts
structuredContent: { items: list, seq, createdAt },
```

This `{createdAt, seq}` pair is the election key of the supersession pattern.